Flagging a result and removing it are different actions, and the hillclimb eval report in the Claude API skill does only the first for a questionable variant. Tables and charts continue to include the variant, while a WARNING badge marks it and shows an explanation on hover. The wording of that explanation is taken from the variant's `suspicious.note` in the hillclimb state schema (v2).